Three quick tests show whether the basics of a Zoom Meeting SDK integration on Windows are working. Does init/auth succeed before a join or start is attempted? Does the join/start flow complete once on the target platform, with no stale state? Do audio, video and share, the core media controls, respond to the events expected of them? The Zoom plugin in Anthropic's `knowledge-work-plugins` repository calls these the "Quick Probes" in its "Meeting SDK Windows 5-Minute Preflight Runbook".